The file-transfer 404 is the one Claude API sandbox-restriction error whose message does not state its cause. Code in a `limited` cloud sandbox of Claude Managed Agents (beta, header `managed-agents-2026-04-01`) can receive it on file upload and download requests, and it is easy to read as a missing file. Diagnose it by finding out which organization owns the API key in use. If the owner is another organization, move the upload or download call out of the sandbox.